**`client.skills.create(display_name=..., files=...)`**

`client.skills.create` uploads a custom skill from a local directory in the Anthropic Python SDK. A custom skill is a folder containing a required `SKILL.md` and any optional markdown files, scripts or resources. The call takes `display_name`, the human-readable name of the skill, and `files`, which is filled by passing the folder path to `files_from_dir`. That helper is imported from `anthropic.lib`. The form below follows the Claude Cookbook custom Skills tutorial published October 15, 2025.

```python
from anthropic import Anthropic
from anthropic.lib import files_from_dir

client = Anthropic(api_key=API_KEY)
skill = client.skills.create(
    display_name="My Skill",
    files=files_from_dir("path/to/skill")
)
```